**Still learning Managed Agents. In Java there's a `mcpServerName` field on some tool builder. Is that the server's URL, or what goes there?**

It takes the name, not the URL. `mcpServerName` belongs to `BetaManagedAgentsMcpToolsetParams`, the MCP toolset that gives a Claude Managed Agents agent (beta) the tools of an MCP server it has declared. The value must match the `name` you passed in `addMcpServer`:

```java
.addMcpServer(BetaManagedAgentsUrlMcpServerParams.builder()
    .name("github")
    .url("https://api.githubcopilot.com/mcp/")
    .build())
.addTool(BetaManagedAgentsMcpToolsetParams.builder()
    .mcpServerName("github")
    .build())
```

Both calls go on `AgentCreateParams.builder()`. The URL appears only in the server declaration, and the toolset points back to it through `"github"`. Both classes are imported from `com.anthropic.models.beta.agents`, and the server's credentials come from a vault that the session attaches.